Tomasz manages cloud infrastructure for a software vendor, and a team lead asks him whether new projects now have to bring their own key. He remembers the rule changing but not what it changed to.

The Compliance API activity feed, `GET /v1/compliance/activities`, holds the answer in its `org_workspace_policy_updated` activities, which record updates to the organization's Workspace Policy. The `external_key` field states whether a Workspace that retains inference data must have a customer-managed key, and which keys it may use, once the update is applied. Its `type` takes one of three values:

- `optional`: a Workspace does not need a customer-managed key.
- `required_any`: a Workspace retaining inference data needs one, and any key is allowed.
- `required_specific`: such a Workspace must use a listed key, or one bound to its user profile.

Tomasz reads `external_key.type` on the most recent update. The field can be null, and it appears only when the organization is enabled for it.